**Turning off the banner and emptying the console pattern in YAML**

Two settings configure the Spring AI Java STDIO weather server for the Model Context Protocol (MCP): the Spring banner is switched off and the console log pattern is given no value. A project that keeps its configuration in `application.yml` expresses them as nested keys:

```yaml
logging:
  pattern:
    console:
spring:
  main:
    banner-mode: off
```

The same result in `application.properties` comes from the lines `spring.main.bannerMode=off` and `logging.pattern.console=`, where nothing follows the equals sign on the second line.